So that later reports have a starting point, every contract imported after a closing receives an opening status based on its tier. Contracts awaiting counterparty consent in Tiers 1 and 2 begin as `consent_pending`, change of control contracts in Tier 3 begin as `coc_triggered`, automatically assigning contracts in Tier 4 begin as `no_action`, and unreviewed ones begin as `not_reviewed`. The status is stored alongside counterparty, type, value, mechanism and tier in a per-contract tracker entry, which the integration-management skill of the corporate-legal plugin in Anthropic's claude-for-legal generates.